A printed reply or error type is of little use if nobody can tell which request produced it. With Claude message batches in C#, position cannot answer that question, because the Anthropic C# SDK's `ResultsStreaming` method may deliver results in any order. Labeling each line solves it, for failures as well as successes. A line beginning with `req-1:` then belongs to the request submitted as `"req-1"`. The label comes from `item.CustomID`:

```csharp
await foreach (var item in client.Messages.Batches.ResultsStreaming(batch.ID))
{
    if (item.Result.TryPickErrored(out var failed))
    {
        Console.WriteLine($"{item.CustomID}: {failed.Error.Error.Type.Raw()}");
    }
}
```